**Q: Something odd happened after I added web search. My code reads the first text block of the Messages API response, and now I only get a fragment of the reply. Is Claude cutting off?**

The likely cause is that you're reading only one piece of the answer. When Claude uses the web search tool, its answer can arrive in several text blocks, with the searches sitting in between them. The first text block may be just one part.

Change your code to go through the response's content, collect every text block, and join them. The joined text is the whole answer. Check `stop_reason` as well, since a value of `pause_turn` means the API paused a long-running turn that you need to continue.